**I've mostly worked in other warehouses. How does the data-context-extractor example tell you to write table names, mixed-case columns and "everything but this column" in Snowflake?**

The Snowflake dialect notes in the example skill generated by `data-context-extractor`, part of the `data` plugin in Anthropic's anthropics/knowledge-work-plugins repository, cover all three.

Tables are referenced as database.schema.table. The example writes the pattern as `SHOPCO_DW.SCHEMA.TABLE` for its fictional company ShopCo, and its queries use names such as `SHOPCO_DW.CORE.FCT_ORDERS`. Case-sensitive names go in double quotes, as in `"Column_Name"`. To drop a column from a select-all, the notes give the `EXCLUDE` form:

```sql
SELECT * EXCLUDE (column_to_exclude)
```